**Which environments limit an agent's web tools**

Running a Claude Managed Agents session in a self-hosted environment, or in one with `unrestricted` networking, does not limit the sites that the agent can search or fetch. Those tools, `web_search` and `web_fetch`, operate on Anthropic's servers outside the sandbox. The environment type that does constrain them is a cloud environment with `limited` networking, through its `allowed_hosts` setting. For tighter control, a developer adds `allowed_domains` or `blocked_domains` to each tool's entry on the agent toolset. Managed Agents uses the `managed-agents-2026-04-01` beta header.